**How to check whether a Claude prompt can be shorter, without spending money**

Suppose you want to know if the prompt that your application sends to the Claude API could be leaner, and whether that would reduce latency. The `/claude-api` skill supports a read-only first pass.

**Step 1: Take inventory.** Write down what the prompt holds and what could go. Then work out which part of the wait a shorter prompt would move in this code.

**Step 2: Apply `prompt-audit`.** When the text of the prompt is the lever, this subcommand is the one to reach for. Compare the prompt with its pattern tables and its keep list, which serve as the reference for three kinds of problem: dated instructions, repeated instructions and instructions that contradict each other.

**Step 3: Stay read-only.** `prompt-audit` includes billed checks, and it can produce a full report and a diff. None of that is required for this pass, because the pattern tables can be applied just by reading the prompt.

**Step 4: Record findings briefly.** For each one, state where it is, which pattern it matches and what you would do about it.

**Step 5: Label each edit a proposal.** Removing text can change answers. An edit earns the name of a win only when the project's eval (its test of output quality) shows that quality held and a timing measurement on the same workload shows a shorter wait. Without an eval, any timing you take is labeled "quality not checked".